**I'm writing a CLI in TypeScript that prints "this will cost about $X" and waits for confirmation before calling Claude. Can someone show the whole thing, count to printout?**

Count the tokens of the planned request with the Claude API's `client.messages.countTokens`, multiply by the per-token input price, and format the result. For `claude-opus-5-6`, input is $4 per 1M tokens, or 0.000004 dollars per token.

```typescript
const countResponse = await client.messages.countTokens({
  model: "claude-opus-5-6",
  messages: messages,
  system: system,
});

const estimatedInputCost = countResponse.input_tokens * 0.000004;
console.log(`Estimated input cost: $${estimatedInputCost.toFixed(4)}`);
```

The call to `toFixed(4)` keeps four decimals, so 12,000 tokens prints as `$0.0480`. Word your confirmation prompt carefully: the figure is an estimate in dollars of the input cost only, and it leaves out whatever Claude generates in reply.